**Q: I'm matching on error codes in Ruby and need minimum SDK versions for `image_dimensions_too_large`, `user_profile_cleared` and `api_key_requester_unconfirmed`. Which releases added them?**

They came in two releases of the Anthropic Ruby SDK. Version 2.12.0 (2026-11-20) added `image_dimensions_too_large`.

Version 2.15.0 (2026-11-30) added the other two, each for a specific area: `api_key_requester_unconfirmed` was added to the Admin API, and `user_profile_cleared` was added to workspace updates. The 2.15.0 release also added error codes for cost report size limits, which are relevant if your code pulls cost reports. To have all three of the codes you named, use anthropic-sdk-ruby 2.15.0 or later.